**Sandbox chart upgrade that activates file copying**

The sandbox chart (`kubernetes/chart`) has to be upgraded in every environment for file copying to take effect in self-hosted Claude Managed Agents on Kubernetes. File copying belongs to the preview Files API and transfers files in and out of sandboxes. From the top directory of your release's archive, supply that environment's Helm release name, namespace, values files, and any `--set` options:

```bash
helm upgrade cma kubernetes/chart --namespace cma -f cma-values.yaml --wait
```

Only new sessions benefit. A session that already has a sandbox doesn't get copying.